A published skill in Claude, one that is in a Team or Enterprise organization's library, is managed by the organization. To update it, you publish again. The new version goes through the same review as the original submission, and everyone who uses the skill stays on the approved version until the update is approved.